**One helper for the first try and the retry**

For an embedded-firmware help desk, a developer wants the shortest Python code that hands a refused question from `claude-opus-5-5` to `claude-opus-4-8` without paying to cache the chat twice. Fallback credit, in beta on the Messages API, does this with a token returned by the refusal. A single helper keeps both requests alike and puts the beta on each:

```python
client = anthropic.Anthropic()
messages = [{"role": "user", "content": "How do I prevent buffer overflows in C?"}]

def send(model, messages, token=None):
    return client.beta.messages.create(
        model=model,
        max_tokens=1024,
        cache_control={"type": "ephemeral"},
        messages=messages,
        fallback_credit_token=token or anthropic.omit,
        betas=["fallback-credit-2026-07-01"],
    )

response = send("claude-opus-5-5", messages)
details = response.stop_details
if details and details.type == "refusal":
    response = send("claude-opus-4-8", messages, details.fallback_credit_token)
print(response.model)
```

The retry has to go out within 5 minutes. Some refusals lack a token; the parameter is then omitted, and any server tools may run and be billed again.